Someone who has just been handed a spreadsheet to audit usually needs two things first: what each tab contains and how the pieces relate. One message asks for both: "Walk me through this model. What's on each tab and how does everything tie together?" Typing it into Claude in Excel is a recommended starting point for any workbook the user didn't build.